**Boolean options of `JoinParam4WithoutLogin`**

`JoinParam4WithoutLogin`, a structure of the Zoom Meeting SDK for Windows, ends with five `bool` fields. They cover starting with video off, starting with audio off, sharing the desktop directly, connecting to audio automatically and starting a recording automatically. The Windows reference in the partner-built Zoom plugin, from Anthropic's knowledge-work-plugins repository, declares them as follows:

```cpp
bool isVideoOff;                    // Start with video off
bool isAudioOff;                    // Start with audio off
bool isDirectShareDesktop;          // Share desktop directly
bool isAudioAutoConnect;            // Auto-connect to audio
bool isAutoRecording;               // Auto-start recording
```